Anyone looking for the place where Anthropic keeps its own plugins for Claude will find them in one GitHub repository, which also hosts a marketplace from which Claude Code users install plugins. That marketplace is called `claude-plugins-official`, and the repository carrying it has the same name under Anthropic's GitHub organization: anthropics/claude-plugins-official.